**Where do Claude artifacts actually work? Half my team is on phones, and someone asked whether we could get them through a cloud provider's platform.**

Artifacts are available in Claude on web and desktop, in Claude Code, and at claude.ai/design for standalone Claude Design until it closes. Phones work too: in Claude for iOS and Claude for Android, users can ask for an artifact, view the result, and edit docs, decks, designs, and sheets. The cloud provider route doesn't work, because artifacts aren't available through third-party cloud platforms. One exception applies to Claude Code: organizations with zero data retention (ZDR) for Claude Code don't get artifacts there.